**Briefing: Claude Code's Monitor tool on Amazon Bedrock, Google Cloud, and Microsoft Foundry**

Anthropic's changelog announced that the Monitor tool in Claude Code had become supported on three cloud platforms: Amazon Bedrock, Google Cloud, and Microsoft Foundry. Plugin monitors were included in the same change. The changelog entry was listed under the Engineering department and the API account type.

*What the tool does.* Monitor runs a command in the background and passes every line of that command's output back to Claude. Because the lines reach Claude while the command is still running, Claude can watch logs and status as they change.

*Where it now works.* Besides the three clouds, the Monitor tool and plugin monitors also work when telemetry is turned off or when nonessential traffic is disabled.

*A related restriction.* Long foreground sleeps, meaning long pauses in which Claude waits in the foreground before looking at a task again, are blocked in those setups too. The block covers Amazon Bedrock, Google Cloud, Microsoft Foundry, and configurations with telemetry or nonessential traffic disabled.

*Version requirement.* All of this needs Claude Code 2.1.310 or later, including the cloud support, the support with telemetry off, and the blocking of long foreground sleeps in these setups.